**Q: I don't use `output_config.format` at all, only tools marked `strict: true`. Do the data retention terms for Claude structured outputs have anything to do with me?**

They apply to you too. Strict tool use, which is what setting `strict: true` on a tool turns on, runs through the same grammar pipeline as structured outputs on the Claude API. It therefore has the same "qualified" eligibility for zero data retention. Prompts and Claude's outputs are not stored. The JSON schema is the only thing cached, and it stays for up to 24 hours since its last use. Restrictions apply to Covered Models here as well.